Framework embedding, signing, architecture slices and the deployment target are the items to examine when a Zoom Video SDK iOS app has binary problems during a build or at runtime. The embedding and signing setup should be confirmed, while architecture slices and deployment target requirements should be reconciled. That guidance appears in "iOS Common Issues", the troubleshooting document within the Video SDK skill of the Zoom plugin, located at `partner-built/zoom-plugin` in the anthropics/knowledge-work-plugins repository.